macOS and Linux are the operating systems, and Pro, Max, and Ultra are the plans, on which Anthropic opened a research preview letting cloud-hosted coding sessions act on the user's own computer. The Claude changelog of November 30, 2026 names the previewed feature as local tool calls from Claude Code cloud sessions, which require the Claude desktop app to be open and connected.